Getting from an escalated feature to a recommendation takes six steps in one skill from Anthropic's `claude-for-legal` repository. The document opens with one paragraph on the feature's function, its novelty and the reason for escalation, then moves to the risks. Two conditional parts follow: the regulatory landscape appears only where relevant, and precedent only where there is some. Options come fifth and the recommendation closes the document. This is the structure prescribed by feature-risk-assessment in the `product-legal` plugin.